Of the six error codes specific to creating a skill version on the Claude API, five use HTTP status 400 and one uses HTTP status 503. A client that receives a 503 from the beta Create Skill Version endpoint, `POST /v1/skills/{skill_id}/versions`, can read `error.details.error_code` in the response body. The endpoint-specific code paired with that status is `cmek_context_unavailable`.